**Q: Cache breakpoints on the Claude API: mandatory to place by hand?**

No. With automatic caching, the Claude API places the breakpoints for you. Explicit cache breakpoints are the alternative, where your code sets the positions.

For a working explicit layout, look at what Claude Code's Claude API skill did when it added prompt caching to the code behind Anthropic's cost measurements. It set three breakpoints: one on the system block, one on the most recent user turn, and one on the user turn before that. With either approach, the cache matches the request prefix byte for byte, so text that varies per request belongs after the last breakpoint.